A platform engineer at a game studio has spent a year tuning the isolated environment where automated jobs run on the studio's own servers. He is interested in a hosted agent product but wonders if he would have to abandon that setup.

With Claude Managed Agents, Anthropic's suite of APIs for building and deploying agents, companies can bring their own sandbox setup and choose where and how it runs. The sandbox is the isolated environment where the agent's work happens, and the agent loop runs on a separate server from it.

Anthropic names two options for a sandbox that the customer controls: running it on the customer's own infrastructure, or running it with a managed provider. The first fits the engineer's situation. Anthropic's September 28, 2026 post said Managed Agents was available as of that day.